Deciding between frontline and senior support depends on what a ticket is about and how complex it is. A password reset, a billing inquiry, a how-to question or a known issue with a documented solution goes to frontline staff, called Tier 1. Account issues, integration troubleshooting, complex configuration and bugs that still require investigation go to senior staff, called Tier 2. This split is set out in the routing table of the ticket-triage skill in Anthropic's customer-support plugin.